**I expected Claude Managed Agents to skip a bad seed event and carry on with the valid ones. Is that how it behaves?**

It doesn't skip anything. Validation of `initial_events`, the events passed when creating a session in Claude Managed Agents (beta), is all-or-nothing. If any single event fails, the whole create request is rejected and no session is created, so the valid events around it don't end up in a partially seeded session. Fix the offending event and submit the full request again.

To work out what counts as invalid, apply the rules you would use when posting to an existing session: per-event content rules are the same as on the send events endpoint. The list also accepts only `user.message` and `user.define_outcome` events.